`ClaudeAgentOptions.env` is the field in the Python Agent SDK (`claude-agent-sdk`) through which you tune API timeouts and stall detection. The SDK runs the Claude Code CLI as a subprocess, and that subprocess reads several environment variables that control these behaviors. Give `env` a dictionary that maps each variable name to a string value, numbers included:

```python
from claude_agent_sdk import ClaudeAgentOptions

options = ClaudeAgentOptions(
    env={
        "API_TIMEOUT_MS": "120000",
        "CLAUDE_CODE_MAX_RETRIES": "2",
        "CLAUDE_ASYNC_AGENT_STALL_TIMEOUT_MS": "120000",
    },
)
```